**Q: I've listed my memory stores with the Anthropic Terraform provider. Which field do I need when I want a session to use one of them?**

The field is `id`. Every object in the `items` list returned by the `anthropic_beta_memory_stores` data source has a read-only `id` string, which is the store's unique ID and has the form `memstore_...`. That ID is what you use to attach the store to a session. The `name` attribute is a separate, human-readable label. Check `archived_at` before attaching a store if you listed with `include_archived = true`, because an archived store can't be attached to new sessions. The provider is in public beta.